Failed requests are what follows a model's retirement on a given platform, and Anthropic's November 23, 2026 notice gave two steps to take beforehand. Users were to replace the model in every place they had selected it themselves, and to have their administrator change any model setting the administrator had made. The model whose retirement prompted this advice is Claude Opus 4.5.